Noor has automated her Claude Code setup with a command hook that runs a script of hers, and she has added a local MCP server for an internal tool. After switching on limits for Claude's shell commands, she saw that the hook could still write outside her project folder.

Claude Code's Bash sandboxing covers commands from the Bash, PowerShell and Monitor tools, along with the programs those commands start. Command hooks and local MCP servers aren't in that group. They run outside the sandbox with the same access Noor has. Commands she excludes from the sandbox also run outside it.

She should regard her hook script and MCP server as programs acting with her full access, and remember that an excluded command isn't held to the sandbox's limits. To limit what Claude Code itself can reach, she can run it in a container or virtual machine.